**Handling the start and delta preview events in Python**

*I've opted in to `agent.message` previews on a Claude Managed Agents stream (beta). What should my Python loop do with `event_start` and `event_delta`?*

Feed both to the SDK helper `accumulate_managed_agents_event`, and keep the resulting snapshots in a dict keyed by event ID:

```python
previews = {}
for event in stream:
    match event.type:
        case "event_start":
            snapshot = accumulate_managed_agents_event(None, event)
            if snapshot is not None:
                previews[event.event.id] = snapshot
        case "event_delta":
            preview = accumulate_managed_agents_event(
                previews.get(event.event_id), event
            )
            if preview is not None:
                previews[event.event_id] = preview
                text = "".join(block.text for block in preview.content)
                print(text)
```

The start event passes `None`, since no snapshot exists yet. Watch the ID location: it is `event.event.id` on a start and `event.event_id` on a delta. Store a result only when it isn't `None`. The buffered `agent.message` later replaces the preview.